The secret store for Claude Platform Linked billing (beta) holds each customer's OAuth access token, refresh token and both expiry times. Only the service that refreshes tokens should be able to read it. The restriction matters because an access token lets whoever holds it bill that customer until it expires. Recovery depends on what went wrong. A leaked token calls for unlinking the customer first and linking them again afterward, while a lost refresh token calls for linking the customer again.